An account sending very long requests kept its standard throughput under the terms Anthropic announced for general availability of 1M context. In Anthropic's words the change was "Full rate limits at every context length," meaning that the account's usual throughput held across the whole million-token window. The models covered by this were Claude Sonnet 4.6 and Claude Opus 4.6.